Claude Models on Google Cloud (Anthropic managed), the Claude API run by Anthropic and billed through Google Cloud, can't have discounts applied to past usage. If you already have a discount, contact your account representative before you begin the account setup steps, the first of which is subscribing in Google Cloud Marketplace. Either your Anthropic representative or your Google Cloud representative is a suitable contact.